Museum visitors type questions into a kiosk, and Claude should answer with the exhibit's wall text right there in the message. The wall texts live on a Model Context Protocol (MCP) server as resources, and the kiosk software reads them through its own MCP client.

To place a resource inside a message, use the Anthropic SDK's resource-to-content helper, one of the client-side MCP helpers. It turns an MCP resource into a Claude API content block, with no manual conversion. In Python:

```python
from anthropic.lib.tools.mcp import mcp_resource_to_content

resource = await mcp_client.read_resource(uri="file:///path/exhibit.txt")
block = mcp_resource_to_content(resource)
```

The name varies across SDKs. TypeScript has `mcpResourceToContent(resource)`, C# has `BetaMcp.ResourceToContent(resource)`, and PHP has `BetaMcp::resourceToContent($resource)`. Go calls it `mcp.ResourceToBlock(resource)`, Java `BetaMcp.mcpResourceContents(resource)`, and Ruby `Anthropic::Mcp.resource_to_contents(resource)`.